**Tracking asynchronous memory-consolidation jobs**

A job that consolidates memory asynchronously is called a Dream, and Anthropic's Compliance API activity feed logs three events for it. If the job is cancelled before completion, the entry has the type `platform_dream_cancelled`, spelled with two l's. Creating such a job is logged as `platform_dream_created`, and archiving it is logged as `platform_dream_archived`. The following request returns the cancellations:

```
GET /v1/compliance/activities?activity_types[]=platform_dream_cancelled
```